**Troubleshooting: two inputs of equal length use different amounts of Claude usage**

*Symptom.* Two messages sent to Claude have about the same number of characters, yet one counts more heavily toward a rate limit or adds more to the API bill. The expensive one contains URLs or unusual words.

*Cause.* Claude usage is measured in tokens, not characters. A token is a chunk of text with a numerical ID, and the number of tokens is what governs how soon a rate limit kicks in and how large an API bill grows. Character count does not fix token count. A 100-character URL, for instance, costs more tokens than a 100-character sentence.

*Background.* A tokenizer, the component that splits text into tokens, can only produce IDs from a limited set called its vocabulary. Most public tokenizers aim for one token per word or subword (a piece of a word), although the best token size and vocabulary size are still being researched. To avoid storing so many specialized words, a subword tokenizer chops rarer words into pieces:

```
[The] [ token] [izer] [ rocks] [.]
```

Here "The" and " rocks" take one token each, while the niche word "tokenizer" takes two, " token" and "izer".

*What to do.*

1. Stop treating character count as a measure of cost, and estimate in tokens.
2. Expect a URL to use more tokens than a sentence of the same length.
3. When predicting the count for a passage, allow more than one token for each rare word.